A browser automation MCP server is one of three helpful options for letting Claude verify UI work during an autonomous task. The other two are the computer use tool and the browser use tool. Each serves as a verification tool, meaning a tool Claude uses to check that its work is correct. Such tools matter more as autonomous tasks grow in length, since Claude then needs to confirm correctness without continuous human feedback.